**Comparing Claude models at different effort levels for cost: how do I know the search is finished?**

The model×effort walk has its ending built in. In an eval-driven cost-reduction search for a Claude app, each cell is one pairing of a model with an effort level, and the incumbent is the current best configuration. The walk ends when two conditions hold together:

1. No cell that you have yet to probe projects to cost less than the incumbent.
2. The extension trigger, the walk's condition for extending the search, is quiet.

At that point the incumbent is the answer. You don't have to run every pairing first, since the test for the remaining cells is their projected cost against the incumbent's.